**How widely do Claude's general prompting techniques hold?**

*I treat everything under "general techniques" as valid for every Claude model. A teammate says that's sloppy. Who's right?*

Your teammate has a point, though your rule holds for most techniques. The general techniques in Anthropic's "Prompting best practices" guide apply to current Claude models, with one exception: a technique that names a model. Treat such a technique as measured on the named model. Suppose a technique mentions Claude Opus 4.8 and your application runs Claude Sonnet 5.6. Test it against your own evaluations before applying it to Claude Sonnet 5.6. A technique that names no model, such as being clear and direct, falls under the general rule.